# Code review: turn cap on a test-fixing agent (Claude Agent SDK, Python)

The change under review adds a production agent that receives the prompt "Fix the failing tests in auth.ts" and sets one limit on the Claude Agent SDK loop:

```python
max_turns=2
```

**Comment 1: this cap stops the agent before it changes any code.** A turn is one pass through the agent loop. An example session for this prompt takes four of them. The first calls `Bash` to run `npm test`. The second calls `Read` on `auth.ts` and `auth.test.ts`. The third calls `Edit` and then `Bash` to re-run the tests. The fourth is a text-only response. A cap of 2 ends the loop ahead of the edit step. That session needs at least:

```python
max_turns=4
```

The number is 4 even though the session makes five tool calls, since one turn can contain several calls. The SDK yields an `AssistantMessage` for each call, so counting those messages overstates the turns. Four covers three tool-calling turns and the final answer.

**Comment 2: removing the cap has a cost too.** With no turn or budget limit, the loop keeps going until Claude finishes on its own. That is acceptable for a well-scoped prompt like this one. If the service later accepts open-ended prompts such as "improve this codebase", an unlimited run can go on for a long time.

**Comment 3: add a budget.** The `max_budget_usd` / `maxBudgetUsd` option caps turns based on a spend threshold. This agent is headed for production, where setting a budget is a good default.